**Questions and answers about Claude Academy's "Building Effective Human Agent Teams (Beta)"**

*How long is the course, and what does it contain?*
It runs 45 minutes across 5 lessons. There is 1 quiz, and the course offers a completion badge.

*Is it a beta course?*
Yes. The word Beta is part of its title on Claude Academy.

*How is the material presented?*
The course follows one team as it moves from single-player AI to multiplayer AI. Single-player AI means asking AI for help with tasks as an assistant, and the move to multiplayer AI is likened to building a human-agent team. Watching that team gives the learner a front row seat to the transition. The aim is for learners to lead the way on multiplayer AI inside their own organizations.

*Does it cover how agents differ from chatbots?*
Yes. One of the listed outcomes is the ability to tell the capabilities of a multiplayer agent apart from those of a traditional chatbot.

*Did AI write the course?*
No. A human-agent team produced it, and the work was divided. All of the content was written and researched by humans. The agents' contribution was helping to refine animations and exercise ideas.

*So was it made without agents?*
That would also be inaccurate. Agents took part, in the two areas named above: animations and ideas for exercises.